# Exam Problem with Model Answer: Planning Claude Tag Access

**Problem.** A Claude Enterprise organization uses the Claude Tag API, a beta available only to such organizations. It manages Bundles, which are named sets of access that Claude can use in Slack. The platform team writes this plan:

> (a) Our pipeline creates a new Bundle for each team through the API.
> (b) It grants each team its tools by attaching the Bundle.
> (c) A Bundle holding sensitive credentials is attached to the workspace so that the private operations channel gets it.
> (d) When a team disbands, the pipeline takes back its access and deletes the Bundle.

Assess each step.

**Model answer.**

(a) This step needs a person. Organization owners and Claude Tag admins create Bundles in claude.ai. The API's role is to attach, detach, and modify parts of a Bundle, such as instructions, GitHub repositories, loaded plugins, credentials for outside services, and allowed and blocked domains.

(b) This is sound. Granting teams their tools from a pipeline is one of four uses for Bundles. The others are giving Claude matching access in several channels or across a workspace, taking back access from a channel or workspace, and updating the instructions for a set of tools.

(c) This overshoots. A workspace attachment makes the Bundle usable across the workspace, in public and private channels, whereas a channel attachment makes it usable in that channel. Since channel members can use their Bundles through Claude, sensitive Bundles should be attached only to private channels. Target the operations channel directly.

(d) Half of this works. The API can detach the Bundle to take back access, but deletion happens only in claude.ai.